Marking a piece of Claude Code or Cowork work with a cost code is possible under three conditions: the session runs locally on the user's machine, it sits outside any claude.ai project, and the user's Claude Enterprise organization is eligible for the feature. Users set these labels themselves. The labels are called tags, and the Claude Compliance API exposes them in the `tags` object of each local session.